The triage-nda skill belongs to the Legal plugin in Anthropic's GitHub repository anthropics/knowledge-work-plugins. It rapidly triages an incoming non-disclosure agreement (NDA) and assigns one of three routing classes: GREEN for standard approval, YELLOW for counsel review, and RED for full legal review. The skill is run as a slash command, and its argument hint is `<NDA file or text>`, so the agreement itself is what gets passed to it.

```
/triage-nda
```